Priya maintains a logistics company's backend and has been pasting the same agent settings into every script her team writes. She wants to define the agent once on Anthropic's side. Managed Agents in the Claude API has an endpoint for this, Create Agent, which is called with `POST /v1/agents`.

The endpoint is in beta, and every request to it has to opt in by sending `managed-agents-2026-04-01` in the `anthropic-beta` header. Her first request looks like this:

```http
POST /v1/agents
anthropic-beta: managed-agents-2026-04-01

{"model": "claude-opus-5-5", "name": "shipment-tracker"}
```

The `anthropic-beta` header takes an array of beta names, so Priya makes sure that her HTTP wrapper keeps `managed-agents-2026-04-01` among them whenever it calls this endpoint.